A request worded as "covenant check", "portfolio update", "monthly financials", "review portfolio company" or "how is [company] performing" matches a trigger phrase of one skill in Anthropic's anthropics/financial-services repository. Those phrases correspond to work such as monitoring compliance with covenants, getting board materials ready and going through a portfolio company's financials. The skill that they call up is portfolio-monitoring.